Sound can be part of a Model Context Protocol (MCP) prompt template when a multi-modal interaction depends on audio context. To include it under the 2026-07-28 specification, a server MUST encode the audio in base64 and MUST supply a valid MIME type, with `audio/wav` as one example.

```json
{"type": "audio", "data": "base64-encoded-audio-data", "mimeType": "audio/wav"}
```

A prompt message whose content has this shape is using audio content, which `"type": "audio"` identifies.